Withdrawing Anthropic's access to your bucket is within your control under the Enterprise Frontier Safeguards (EFS) beta, but it carries a risk. For Sealed Safety Data (prompts, responses, and model reasoning encrypted in Anthropic's format), the workspace concerned may see its requests refused for as long as access stays removed. Whether the bucket is on Amazon S3 or Google Cloud Storage, work in sequence through the steps titled "Stop using your bucket."